**I'm new to this. Is multiagent orchestration generally available on some models, and which clouds can I use it on?**

It's beta across the board. Multiagent orchestration, the Claude Managed Agents feature that lets one agent coordinate with others inside a session, has beta status on every model. Your requests need the `managed-agents-2026-04-01` beta header. Four platforms offer it, all in beta: the Claude API, Claude Platform on AWS, Claude Models on Google Cloud (Anthropic managed), and Amazon Bedrock. Check one restriction before you choose Amazon Bedrock. There, an agent's `multiagent` block accepts just the `coordinator` type, and neither the `multiagent_20261001` type nor advisor models can be used.